Tomasz tests MCP servers on a remote Linux box that has no desktop and where he may not install packages, so an OS keychain is out of reach. He still doesn't want readable tokens in his home directory. The MCP Inspector gives him two options without a keychain.

The first is to encrypt the secrets file with a generated key. `MCP_INSPECTOR_SECRET_KEY_FILE`, the preferred variable, points to a file holding the passphrase, while `MCP_INSPECTOR_SECRET_KEY` holds the passphrase itself. Setting both, with a non-blank `MCP_INSPECTOR_SECRET_KEY`, is an error.

```bash
export MCP_INSPECTOR_SECRET_KEY_FILE=~/.config/mcp-inspector/secret-key
```

The second keeps secrets off disk entirely, at the cost of re-entering them each session:

```bash
export MCP_INSPECTOR_SECRET_STORE=memory
```

Tomasz should weigh one caveat when he chooses: even encrypted, secrets on disk carry moderate risk.